**`user_message_uuid` and `request_sent_wall_ms`**

`user_message_uuid` and `request_sent_wall_ms` are optional fields on the success result message of the Claude Agent SDK for TypeScript. Version 0.3.216 added the pair for cross-host request-latency correlation, that is, for lining up the latency of a request across more than one host. Both were added to the success result specifically, and either may be missing because they are optional.